**`query()` as the migration target for V2 sessions**

The `query()` API of the TypeScript Agent SDK, along with the session options it accepts, is what code should move to when leaving the V2 session API, which was removed in version 0.3.142. It covers two session needs. Passing an `AsyncIterable<SDKUserMessage>` gives a multi-turn conversation, and setting `options.resume` continues a session that was saved earlier.